**Python or TypeScript scripts under a Rust host**

Mei-Ling is writing a data-analysis assistant in Rust that talks to Model Context Protocol (MCP) servers. Her analysts read Python, her front-end colleague prefers TypeScript, and she has been sketching her own interpreter for running the model's scripts in isolation.

Before building one, she can look at the example sandboxes for MCP programmatic tool calling (code mode), where the model writes code that calls tools.

- **Python:** Monty is a minimal Python interpreter built for AI use cases, with no I/O by default. Its host language is Rust, and it is experimental.
- **TypeScript:** pctx incorporates code mode concepts as a library, with low-level Rust support. Its host language is Python or Rust, and it is early-stage.

Either one matches her Rust host. Neither is an endorsement, so Mei-Ling should evaluate how mature each project is for her workload.